An Amazon Bedrock account that enabled data retention earlier for a different model may find that the same retention covers Claude Opus 5.6 too. More generally, using the model through a cloud platform might require turning retention on. The reason is the model's 30-day data retention requirement, which holds on cloud platforms and exempts only organizations eligible to use Claude Opus 5.6 with zero data retention (ZDR).